**Running already-due timers without moving time in a Claude Code mod test**

A Claude Code mod might schedule a chain of `$.clock.after` calls with zero delay. In a test that uses the mock clock from `mock.clock(on)` in `claude-code/testing`, those timers are due right away, and the test may want them to run while the clock keeps its current reading. The method that runs due timers and leaves the time unchanged is `settle`, called as `await clock.settle()`.